**Self-hosted Managed Agents: do I have to supply the tokens for protected MCP servers myself?**

Not if you use workload authorization grants. They were added in beta to self-hosted Claude Managed Agents on December 9, 2026, as part of agent identity.

With these grants, your server can get an OAuth access token for each agent, and that token takes the place of one that you supply. Agents can then call MCP servers that an authorization server protects. The token is obtained per agent, and in the self-hosted setup it's your server that obtains it.